**Voyage AI's HTTP embedding endpoint**

`https://api.voyageai.com/v1/embeddings` is Voyage AI's embedding endpoint, and it takes POST requests. The request header must contain the API key. Anthropic's Claude Cookbooks embeddings guide shows this call:

```bash
curl https://api.voyageai.com/v1/embeddings \
  -H "Content-Type: application/json" \
  -H "Authorization: Bearer $VOYAGE_API_KEY" \
  -d '{
    "input": ["Sample text 1", "Sample text 2"],
    "model": "voyage-2"
  }'
```

The JSON body holds `input`, which is a single string or a list of strings, and `model`. It may also include the optional `input_type`, `truncation` and `encoding_format`.